**Missing keyring after a minimal Claude Desktop install**

Installing the Claude desktop app on Linux (beta) with `--no-install-recommends`, or on a minimal image that leaves out recommended packages, means apt doesn't add a keyring. On a desktop other than KDE Plasma with no keyring present, the app has nowhere to save your sign-in, and you have to sign in at each launch. Adding GNOME Keyring solves it, and the command for that is `sudo apt install gnome-keyring`.